**Am I right that some of BlockchainQuery's tools aren't tied to one particular blockchain protocol?**

You are. Among the tools listed for BlockchainQuery, the Claude marketplace plugin for live blockchain data, two are general: `list_chains` and `get_chain_info`. They open the list, and they are the only entries with no protocol prefix. Every other listed tool begins with the name of the protocol it serves, which is `evm_` for EVM (Ethereum Virtual Machine) networks, `solana_` for Solana, `cosmos_` for Cosmos or `sui_` for Sui. A name such as `solana_get_balance` shows the pattern that the two general tools lack.